For a hackathon team building a lost-pet matching app, Olu is writing a one-page cheat sheet. Teammates keep asking how to see and change the sign-ins that the `ant` CLI saved for calling the Claude API. The CLI calls each saved sign-in a profile, and three `ant profile` subcommands inspect and edit profile state directly:

```bash
ant profile list
ant profile get --profile other-ws
ant profile set workspace_id wrkspc_01... --profile other-ws
```

The first shows the profiles, the second displays the one named `other-ws`, and the third writes a new workspace ID to it. Olu's sheet needs a warning beside the third line: the edit changes the config, but a token issued earlier stays tied to its old workspace. Running `ant auth login --profile other-ws` afterward mints a token that matches the new one.